**Contents of the data quality report**

The data quality report of `data-consolidate`, a skill in Anthropic's Claude for Manufacturing plugin, carries each source's freshness and coverage window, row counts in versus joined per entity, every normalization rule applied, every integrity flag by name and count with example rows, and one line per finding on what it means for the plant. It includes the reconciled figures block, giving each count with the filter that produced it. Where routings or actuals were read, it adds time-unit flags with both units named, work centers with no cell, and each `probable_standard` row (a likely posted standard) with its arithmetic, or names the routing tab missing.